An open-source maintainer's release helper is busy building packages when she sends one more wish about the changelog. The app currently cancels the run and starts over with both requests combined.

The Claude Messages API lets the app pass her words along without restarting the turn. It appends a mid-conversation system message, a `role: "system"` entry in `messages`, after the `user` message that delivers the `tool_result` blocks. On `claude-opus-5-6` the entry looks like this:

```json
{
  "role": "system",
  "content": "The user sent the following message while you were working: also update the changelog before you finish."
}
```

Two limits apply. Only input from the conversation's own end user may be relayed, never tool output or other third-party text. The pattern also excludes Claude Sonnet 5.5 and Claude Haiku 5.5, which might ignore such a message as untrusted. On those models, her words go in a `text` block after the last `tool_result` in the same `user` message.